How an identity obtains database credentials determines one part of the IAM policy it needs for the Redshift Data API. Anthropic's claude-tag-plugins redshift-api reference covers three setups. With `DbUser` on a provisioned cluster, the grant is `redshift:GetClusterCredentials` or `GetClusterCredentialsWithIAM` on `dbuser:<region>:<account>:<cluster>/<dbuser>` and `dbname:.../<database>`. On Serverless it is `redshift-serverless:GetCredentials` for the workgroup ARN, and with Secrets Manager it is `secretsmanager:GetSecretValue` for the secret ARN. The other part, granted on the cluster or workgroup ARN, covers the API's own actions, including `:ExecuteStatement`, `:DescribeStatement` and `:GetStatementResult`, under the `redshift-data:` prefix.